For a Claude Managed Agents agent to hand work to other agents, its configuration lists who it may delegate to. That roster is the `predefined_agents` list inside a `subagents` object. A sibling `workflows` setting covers dynamic workflows, a feature that stays on until it is disabled. Both sit in the agent's optional `multiagent` field, written as `{type: "multiagent_20261001", subagents: {type: "enabled", predefined_agents: [...]}, workflows: {type: "enabled"}}`.